`case_id`, `flags` and `overall` are the top-level keys in the JSON returned by a per-case eval auditor, the model call that reviews one case of a Claude eval:

```
{"case_id": "...", "flags": {"ambiguous": {"flagged": bool, "reason": "..."}, ...}, "overall": "ok" | "review" | "broken"}
```

`flags` maps each flag name to an object holding a boolean `flagged` and a `reason` string. `overall` takes one of three values. After the run, cluster the results by flag type and surface the top issues together with example case IDs.